In Fatima's logistics app, dispatchers must fill in a city for a forecast lookup, and they often mistype it. She also needs the forecast data itself. Two Model Context Protocol (MCP) methods cover these separate jobs.

`completion/complete` suggests parameter values and returns an array of suggested values. It is offered by servers that declare the `completions` capability. For the resource template (a parameterized URI) `weather://forecast/{city}/{date}`, typing "Par" for `city` might suggest "Paris" or "Park City".

`resources/read` retrieves a resource's contents and returns resource data with metadata. After the dispatcher has chosen values, Fatima's application sends it a filled-in URI such as `weather://forecast/Barcelona/2027-06-15` and gets the forecast back. Completion helps find valid values without knowing the exact format, while the read request fetches the content.